An empty filter result, or a list of `nil` roles, is a typical symptom after upgrading to Claude API Ruby SDK v2 (API version `2026-10-21`). The empty result comes from `is_a?(Anthropic::MessageParam)`, which now answers `false`. The `nil` values come from `message[:role]`, because an instance made with `.new` leaves `:role` out of `to_h`. Matching with `when Anthropic::MessageParam` or with `grep` continues to work, and the `role` method supplies the role:

```ruby
typed = messages.grep(Anthropic::MessageParam)
roles = typed.map(&:role)
```